**Q: Can the Champion Kit plugin run recurring checks for me? What should I watch out for if nobody is supervising them?**

Run `/champion-kit:routines` in Claude Code and it gives you ready-to-paste `/schedule` lines for five recurring jobs: a weekly patterns digest, a monthly stale guidance check, a weekly question digest, a quarterly maturity check, and a monthly lead update draft. Scheduled tasks are in research preview.

These tasks run unattended in the cloud, so each line is worded defensively: it limits what it reports, makes no edits, and tells the session not to call connectors. The Champion Kit README advises keeping that wording intact and removing every connector you can when you paste a line.